At a game studio, the tools director wants Claude Code to connect to exactly two hosted services, an asset tracker and a build dashboard. The configuration she inherited lets in any hosted tool that nobody has blocked.

The cause is in the JSON on the Enterprise Admin Console's **Claude Code** page. In the `allowedMcpServers` list, this entry allows every remote MCP server that the organization hasn't blocked:

```json
{ "serverUrl": "*" }
```

To narrow access, she replaces `*` with the URL of the asset tracker and adds a second `serverUrl` entry for the build dashboard, since each URL needs its own entry. Once the `*` entry is gone, the remote servers that developers, projects, and plugins add connect only if they're on the list. The list has no effect if **Allowed plugin MCP servers** is filled in on the **Connectors** page, because Claude Code then ignores it.